Noor teaches a coding bootcamp where some students use Macs and others use Windows. When Claude Code reports that it can't connect, she needs one quick test that shows whether a student's machine can reach Anthropic's API host at all.

The test is a `curl` request, run from the same shell where Claude Code failed:

```bash
curl -I https://api.anthropic.com
```

Windows PowerShell needs a slightly different command. There, plain `curl` is a built-in alias for `Invoke-WebRequest`, so students type the executable's full name to avoid it:

```powershell
curl.exe -I https://api.anthropic.com
```

If the request fails, Noor checks the common causes of Claude Code's connection errors: no internet access, a VPN blocking `api.anthropic.com`, or an unconfigured proxy. If `curl` succeeds but Claude Code still fails, the cause is usually something between the runtime and the network rather than the network itself.